Before prepaying for discounted Claude usage, a subscriber has a setup step to finish, which is turning on usage credits. The Claude Help Center has one guide for this covering Pro, Max, and Ultra, titled "Manage usage credits for paid Claude plans," and another for Team, titled "Manage usage credits for Team and seat-based Enterprise plans." Only after usage credits are enabled is it possible to buy usage bundles.